A platform engineer wants to feed a dashboard with numbers on how staff use Claude's links to tools like GitHub and Atlassian. Before writing any code, he needs to know whether his company qualifies and what kind of key to request from his administrator.

Two conditions apply to Get Connector Usage, the beta Claude API endpoint at `GET /v1/organizations/analytics/connectors`. First, it is available to organizations on a Claude Enterprise plan. Second, the request must use an API key that carries the `read:analytics` scope. He should confirm the plan, then ask for a key with that scope specifically, since the endpoint requires it. With both in place, he can call the endpoint with a `date` in YYYY-MM-DD format and receive usage metrics per connector for that UTC day.